**User updated a cost code, then closed Claude Code. When does the API catch up?**

Only after that session makes another Claude API call. In the Claude Compliance API, a local session's `tags` object holds the tags sent with its latest retained call, so an edit isn't visible until a newer call carries it. Tags are user-set labels on local Claude Code or Cowork sessions in eligible Claude Enterprise organizations.

Don't wait for an event either, because the Activity Feed doesn't record tag changes on local sessions. Instead, poll the local session list with the `updated_at.gte` filter and overlap the windows: set each run's bound a few minutes before the previous run's start time, then deduplicate on `id`.